"Let it do whatever comes up," said the owner of a pottery studio, describing the all-round helper she wanted. Her nephew Kofi, writing the raw HTTP request, wondered whether such a broad brief meant switching on internet lookups just in case.

For Claude Managed Agents (beta, `managed-agents-2026-04-01`), the guidance points the other way: a general-purpose or open-ended job keeps the web tools off. They should be enabled only when the job as described needs the web. There are two of them in the built-in `agent_toolset_20260401` toolset, and each has its own item in the entry's `configs` array on `POST /v1/agents`:

```json
"configs": [
  { "name": "web_fetch", "enabled": false },
  { "name": "web_search", "enabled": false }
]
```

Kofi includes both items and tells his aunt how to switch them on. If a later job really requires the web, setting `enabled` to true on `web_fetch` or `web_search` does it.